**Design note: who holds Claude verification data and under what terms**

Identity verification on Claude confirms who a user is with a government-issued photo ID and, where requested, a live selfie. Responsibility for that material is split between Anthropic and its partners.

*Choice of partner.* Anthropic selected Persona Identities, called Persona for short, to carry out identity and business verification. The selection rested on the strength of Persona's technology, its privacy controls, and its security safeguards.

*Custody.* The ID and selfie are collected by Persona and held by Persona, outside Anthropic's systems. Encryption covers all data passing through and to Persona, both in transit and at rest. Anthropic retains a way to see verification records through Persona's platform when a need arises, for example to review an appeal, yet it neither copies nor stores those images.

*Control.* Although Persona holds the images, Anthropic is the data controller, the party that decides how the data is used and how long it is kept. Anthropic's fraud prevention partners are limited by contract. They may use the data only to provide and support verification and fraud prevention, and they must guard it with industry-standard security controls.

*Disclosure.* Verification data stays among the user, Anthropic, and Anthropic's fraud prevention partners. The exception is a case where Anthropic is legally required to respond to valid legal processes. No third party receives the data for marketing, for advertising, or for any purpose unrelated to verification and compliance.